A Maintainer in the Model Context Protocol (MCP) project is stretched thin and wants a highly capable colleague promoted before the required waiting period has passed. His idea is to settle it in a private chat and add the person quietly.

SEP-2148, the MCP Contributor Ladder (created 2026-01-15, status Final), which defines MCP's roles and advancement criteria, does not allow that shortcut. Exceptions to its minimum advancement timelines are possible, but two things are required: explicit approval from Core Maintainers, and a documented rationale. A Maintainer's own agreement or an unspoken understanding doesn't satisfy the rule.

So he writes down why this case justifies advancing early and asks for Core Maintainer approval. The minimums exist for security and trust-building, since rapid privilege escalation increases security risk. Without the approval, the normal timeline stands.